**Writing types for the Claude Compliance API. What's the top-level shape returned by the remote session `/messages` call?**

There are three top-level keys. `session` is an envelope that describes the session, `data` is the paginated array of messages, and `next_page` is the pagination value, which is `null` on the last page. This is what the envelope looks like in a response from `GET /v1/compliance/apps/sessions/remote/{session_id}/messages`, an endpoint available to Claude Enterprise organizations only:

```json
{
  "id": "cse_01WpQrStUvXyZaBcDeFgHjK6",
  "organization_uuid": "91012d09-e48b-438e-a489-1bebfd8fa6f9",
  "user": {
    "id": "user_01WxYzAbCdEfGhJkMnPqRsTu",
    "email_address": null
  },
  "agent_id": null,
  "started_by_user": null,
  "status": "active",
  "created_at": "2026-07-01T17:04:05Z",
  "updated_at": "2026-07-01T18:00:41Z",
  "product_surface": "cowork_remote",
  "claude_project_id": null,
  "scheduled_task_id": null,
  "tags": {}
}
```

Let your types accept `null` for `user.email_address`, `started_by_user`, and `claude_project_id`, because this endpoint always returns them as `null`.